**Q: I'm new to Anthropic's organization API and keep running into "Connector Request Block." What is that, and how do I refer to a specific one?**

A Connector Request Block is a resource in Anthropic's beta organization API that blocks one directory connector for an organization. Each block covers a single connector, and you address it by that connector's `directory_connector_id`. The collection lives at one path, and an individual block sits under it:

```
/v1/organizations/connector_request_blocks
/v1/organizations/connector_request_blocks/{directory_connector_id}
```

The first path lists the organization's blocks with `GET`. The second accepts `GET` to retrieve a block, `POST` to set it and `DELETE` to remove it. Once a block is removed, members of the organization can ask for that connector again.